When several runs of one identical prompt lead Claude to give answers that disagree with each other, the disagreement is a possible sign of hallucination, the generation of false or context-inconsistent text. A developer can look for this signal on purpose by repeating the prompt and setting the results side by side. The method is named Best-of-N verification.